**Ending work that continues after a turn has stopped**

If the goal is to keep runtime from accruing once a turn stops, waiting for a timeout on the scripts won't help, because none applies to them. In Claude Managed Agents (beta) with async tools, most stops leave the agent's scripts open, and the thread reports `running` for as long as they work. Only some scripts are ended by the server when the stop is the budget. The action that ends the open scripts is an interrupt of the agent.